**What does a plugin server need for sign-in outside Code?**

*Experienced admin here. What must be in place so users can OAuth into a plugin's remote MCP server outside Code in Claude Desktop on 3P?*

The main requirements fall in three places:

- **Device:** `disableDeepLinkRegistration` is unset or `false`, and users' browsers can open `claude://` links.
- **The `.mcp.json` entry:** it has no `oauth.clientId`, no `headersHelper`, and no `${…}` placeholder in `url` or `headers`.
- **Authorization server:** it supports dynamic client registration and accepts this redirect URI:

```
claude://claude.ai/mcp-auth-callback/sdk
```

If a server can't meet these, replace it with a managed MCP server: a `managedMcpServers` entry with the same `url` or name, which Claude Desktop uses in place of the plugin's server.